**A colleague told me that fine-grained tool streaming on Claude Platform isn't HIPAA eligible. Was that correct?**

No, your colleague is mistaken. Fine-grained tool streaming is eligible for HIPAA readiness, and its HIPAA status is Eligible. This is the feature that passes a tool's input to your client as Claude generates it, with no server-side buffering or JSON validation, once you set `eager_input_streaming` to `true` on a user-defined tool in a streaming request.

The status applies to the `/v1/messages` endpoint. The feature also has a separate zero data retention status, which reads Eligible with restrictions applying to Covered Models. The HIPAA entry reads just Eligible.